Data sharing must be turned on before Claude Opus 5.6 (`claude-opus-5-6`) can be called on Claude Models on Google Cloud (Google managed). Until then, requests return a 403 error. Projects approved to use the model with zero data retention (ZDR) are exempt from this step. The condition is part of how the model's data retention requirement applies on that platform.